Halfway through setting up a self-hosted Agent Proxy for Claude Code runners, Lena reaches a step that installs `serving-ca.crt` and another that checks `tls.crt`. She has neither file, because her load balancer terminates TLS in front of the proxy.

With a TLS terminator in place, two substitutions apply to every such step. The terminator's certificate takes the place of `tls.crt`, and the certificate authority (CA) that signs it takes the place of `serving-ca.crt`. The terminator's certificate must still name the host that runners use to connect.

The interception CA, which the proxy uses to sign a certificate for each host a session reaches, stays exactly as it is. If Lena's terminator certificate comes from a public CA, her runners need no addition to their system CA bundle for that CA.